After sending a request with custom tools to the Claude Messages API, an application has to tell a finished answer apart from a request to execute something. In the latter case the content carries at least one block that identifies the tool by `name`, supplies its arguments as `input` (for example `{"location": "San Francisco, CA"}`), and has an `id`. Those are `tool_use` blocks, and the response that contains them reports `stop_reason: "tool_use"`.